# Pre-update checklist: workspace folders and SSH hosts in Claude Desktop

Run through this list before devices move to Claude Desktop v18.19841.1 (2026-12-01) or later. It covers `allowedWorkspaceFolders`, the managed list of workspace folders, and the Beta key `sshHostProgramsPreinstalled`.

**Folder modes**

- Find every folder whose `mode` is `ro`. In v18.19841.1 the app began refusing changes by Claude's file tools in Code to such folders. This applies on a computer, or a Linux or macOS SSH host, that has Claude Code managed settings.
- Set `mode` to `rw` for each folder that Claude should be able to edit.

**Folder paths**

- Check whether the list includes the home folder or a folder above it. If so, Cowork and Chat skip `~/.claude/CLAUDE.md` and `~/.claude/rules`.
- Note which listed folders on SSH hosts are symbolic links. Should one stop working, find the link's destination and list the project folders there.

**Preinstalled programs on SSH hosts**

- Decide whether to use the boolean `sshHostProgramsPreinstalled` (JSON path `codeSurface.sshHostProgramsPreinstalled`), which has the app use preinstalled programs on SSH hosts. It joined the configuration reference in v18.19841.1, though some earlier versions already read it.
- Confirm that it comes from device management, the only place it is read. A local configuration file, a bootstrap server or the Admin Console cannot set it.
- Schedule host preparation ahead of every release. Devices that update before a host is filled for that release cannot connect to it.
- On Windows, review per-user policy first. When this key is in machine policy, all per-user policy is hidden.